The guest policy, `guest_policy` in the Claude Tag API, takes one of three objects and governs Claude for every person in a Slack channel, not only the guest, while a Slack guest is present. `{"type": "allow"}` is **Full access** in claude.ai, and Claude answers. `{"type": "restrict"}` is **Restrict**, and Claude doesn't answer. `{"type": "channel_only"}` is **Channel only**, and Claude answers using just the Bundles attached to that channel. An organization without access to `channel_only` gets `400` when setting it. The API is a Claude Enterprise-only beta.